An operations lead at a company that runs trade fairs already keeps her events on the ADITUS Evo platform and uses Claude for everyday work. She wants the assistant to reach the event platform directly, so that she can stop copying figures from one window into another.

ADITUS Evo, an MCP connector listed in the Claude marketplace at claude.com/marketplace/plugins/aditus-evo, is the link she needs. A connector of this kind gives an AI assistant a set of named tools for working with an outside system, and this one connects AI assistants with the ADITUS Evo event platform. The connector and the platform share the same name. To set it up, she opens the listing and selects "Add to Claude", a link that opens in a new tab.